How a contract begins, renews and ends is reviewed through a set checklist. Termination for cause is examined for its cure period and its definition of cause, while termination for convenience is examined for availability, notice period and early termination fees. The checklist also covers initial and renewal terms, auto-renewal and its notice periods, wind-down period and obligations, and what follows termination: data return, transition assistance and survival clauses. Anthropic wrote these instructions for Claude into the `/review-contract` skill of its legal plugin.